# Reference: where each OpenTelemetry option goes in the Anthropic Go SDK

The Anthropic Go SDK exposes its OpenTelemetry settings through the `option` package. Three of the options below are given to `anthropic.NewClient` and configure a client. The fourth is given to an individual call as a request option.

| Option | Passed to | Purpose |
|---|---|---|
| `option.WithTracerProvider(provider)` | `anthropic.NewClient` | Hands the client a tracer provider directly |
| `option.WithOpenTelemetryTracesContentMode(...)` | `anthropic.NewClient` | Sets the traces content mode |
| `option.WithoutOpenTelemetry()` | `anthropic.NewClient` | Turns OpenTelemetry off for that client |
| `option.WithOpenTelemetryConversationID(...)` | A call such as `client.Messages.New` | Sets the conversation ID for that call |

## Client options

A tracer provider is the OpenTelemetry object that produces spans. The client below receives one explicitly and selects a content mode with the constant `option.OpenTelemetryContentModeContent`. A second client in the same program opts out of OpenTelemetry.

```go
traced := anthropic.NewClient(
    option.WithTracerProvider(provider),
    option.WithOpenTelemetryTracesContentMode(option.OpenTelemetryContentModeContent),
)
untraced := anthropic.NewClient(option.WithoutOpenTelemetry())
```

## Request option

A chat backend typically serves many conversations from one client. Because the conversation ID can travel with a single request, each call is able to carry its own value after the context and parameters:

```go
message, err := traced.Messages.New(ctx, params, option.WithOpenTelemetryConversationID("conv_42"))
```

The ID is a string, and `"conv_42"` is an example value.